**How to send a dashboard from Claude to Perplexity Computer**

These steps follow the Claude marketplace listing for the Perplexity Computer plugin.

**Before starting.** Know where the cost falls. Usage of the plugin is billed against the credits in the user's Perplexity account.

**Step 1: Add the plugin.** The listing page carries an "Add to Claude" link, which opens in a new tab.

**Step 2: Send the dashboard.** In Claude, follow the menu path Share > Export > Send to, and send the dashboard to Perplexity Computer.

**Step 3: Let Computer rebuild it.** Perplexity Computer takes the dashboard and reconstructs it in a new thread.

**Step 4: Continue in Perplexity.** The new thread remains open for further work, so the user can carry on with the rebuilt dashboard there.

**Tools that come with the plugin.** Four tools are listed, under these exact names:

```
create_asset_download
import-claude-dashboard-from-url
list_thread_assets
read_thread
```

The spelling is not uniform across the four. The tool `import-claude-dashboard-from-url` separates its words with hyphens, while `create_asset_download`, `list_thread_assets` and `read_thread` use underscores. The listing gives the tools by name only, without parameters or individual descriptions.